**How to roll out Claude Ship on a repository**

These steps are for admins setting up Claude Ship, Anthropic's product for reviewing, fixing, and approving pull requests, introduced in beta on November 23, 2026. Once it is on for a repository, it works across the team's pull requests automatically, and developers do not have to run the `/ship` command in Claude Code.

1. **Confirm eligibility.** Claude Ship requires a Claude Team or Enterprise plan and repositories on GitHub. Organizations with Zero Data Retention, the HIPAA configuration, or customer-managed encryption keys cannot use it.
2. **Turn on the review and fix agents.** An admin enables Code Review, which posts findings, and PR Steward, which works on fixes, one repository at a time.
3. **Choose the repository's settings.** Pick a review level of Quick, Standard, or Deep, decide when reviews run, and configure spend limits. Claude Ship works with the branch protection and required checks that the team already has.
4. **Add an approval policy.** Claude Approvals, the agent that makes the approval decision, is activated differently: it starts when a connected repository has a policy file on its default branch. An admin can turn it off.
5. **Observe before enforcing.** For most customers, Anthropic recommends running Claude Approvals in observe-only mode first. After the team has built confidence, it can configure branch protection to require Claude Approvals' green light.

Observe mode can still produce charges. Although Claude Approvals carries no base charge, any classifiers in the policy are billed on the tokens they use, and a policy that uses Claude's review triggers a billed Code Review even while it is only observing.